Content can disappear from the Claude Compliance API in several ways: a delete call removes it permanently, a retention policy removes it, or, for files and artifacts, a user deletes the chat in claude.ai. One of these is the usual explanation when an ID that worked before stops resolving. The response for a deleted ID, as for one that never existed, is a 404 with the resource or resource type named in its message.